**Q: One image, several analyses needed. Send it to Claude once or many times?**

In a parallelization workflow, you send it many times. This pattern splits a complex task into sub-tasks that run simultaneously, and the same input, such as an image, can go to Claude in each of them with a different specialized prompt. Every request focuses on just one aspect of the task. With a photo of a part, one request analyzes its suitability for metal, another evaluates polymer options, a third considers ceramic materials, and so on. The image stays the same across requests while the accompanying prompt changes. A final request then combines the separate analyses into a recommendation.